Priya manages developer tooling at a logistics company, and she keeps a spreadsheet of Claude Code features that engineers should avoid because they would save conversations on Anthropic's side. She wonders whether she must police that list herself.

Her organization runs Claude Code on Claude for Enterprise with Zero Data Retention (ZDR), under which Anthropic does not store prompts and model responses after the response is returned, except where needed to comply with law or combat misuse. With ZDR enabled, certain features that require storing prompts or completions are disabled automatically at the backend level. The set includes cloud sessions, Claude Tag, Artifacts in Claude Code, feedback submission and Remote Control. Priya should expect it to change, because future features may also be disabled if they require storing prompts or completions.